Screenshots, mouse commands and keyboard commands are how Claude operates a graphical user interface (GUI), a web app or another visual interface through the Claude API. The developer picks where the environment lives: they can run it themselves, which is the self-hosted client-side option, or use an Anthropic-hosted one, which is the server-side option. The Anthropic-provided tool that offers this interaction, with both hosting choices, is computer use.